A self-hosted worker should run on your own infrastructure when its Claude API calls need to leave a `limited` sandbox in Claude Managed Agents (beta). Beyond worker calls, some calls move to a custom tool because the agent needs their results, and some can become multiagent orchestration. Everything that remains, calls that save vault credentials included, is made from your own machine, your CI or your servers.